**What's the 20-character string in our EFS role names, and does it matter?**

It matters a lot. The Enterprise Frontier Safeguards (EFS) Terraform file forms an external ID for the IAM roles, `anthropic-efs:<organization_id>`, or `anthropic-efs:<organization_id>:<user_profile_id>` when the bucket serves one customer. It hashes that ID with the bucket name to make the role names this bucket's own:

```hcl
role_digest = substr(sha256("${local.external_id}/${var.bucket_name}"), 0, 20)
```

Because of this, a reapply with a different `organization_id` or `user_profile_id` stops and says why. Forcing it through replaces the roles, and if "Test setup" in the Claude Console has already passed, Anthropic can no longer reach your bucket.